**Q: I'm new to the Anthropic Python SDK. How do I print which plugins our Claude Tag Bundle loads in Slack?**

Call `retrieve` on the Bundle plugins resource and pass the ID of the Bundle, the object that gives Claude tools in Slack. That ID starts with `capp_`. Then loop over `plugin_ids` on the result:

```python
import anthropic

client = anthropic.Anthropic()

result = client.beta.organization.claude_tag.bundles.plugins.retrieve(
    "capp_011CZkZjLP1cWxj5EtMmdgbq"
)

for plugin_id in result.plugin_ids:
    print(plugin_id)
```

Before running it, set `ANTHROPIC_API_KEY` to an Enterprise Admin API key that has the `read:claude_tag` scope. The method belongs to the Claude Tag API, which is in beta and limited to Claude Enterprise organizations, so the path begins with `client.beta`.